Two location values matter especially when containment records where suspect parts are: `at_customer` and `installed_at_customer`. Any suspect quantity placed at either one immediately triggers what Anthropic's Claude for Manufacturing plugin calls an escape. The term is defined in the plugin's `ncr-writeup` skill, which handles nonconformance reports (NCRs), and it means that a nonconforming part has reached a customer.